Marguerite builds sets for a regional theatre. Claude has just generated a model of a staircase unit for her through the Trimble SketchUp connector, and she wants to check it, nudge a few parts by hand, and try another version before the director's meeting.

She has two places to look at it. Models made with the SketchUp connector for Claude can be previewed in Claude, or opened in SketchUp to evaluate, iterate or manually modify them. A quick preview lets her see the result inside the conversation, and opening it in SketchUp is where she can make her own manual changes. The work need not stop at one pass: Trimble's listing says users can iterate with Claude and SketchUp to refine model versions as desired, so Marguerite can keep revising until the staircase suits the production.